Keeping both engineers and agents merging during a deploy freeze, with no added risk to the peak, is one practical problem on the agenda of a Shopify talk listed on claude.com for December 3, 2026. Deliberately breaking your own systems months before customers get the chance is a second. The two topics appear in the listing for the webinar "Engineers, agents, and Black Friday: what Shopify learned at peak."